**What signature should my approval callback have?**

*I want a terminal prompt before my Claude Managed Agents session runs a paused tool. Is there an interface in the Go SDK that I implement?*

A plain function of your own does the job. It takes the stream event, of type `anthropic.BetaManagedAgentsStreamSessionEventsUnion`, and returns a `bool`. The answer can come from a person or from a rule in your application, and it should be false when the run is unattended.

```go
func approve(e anthropic.BetaManagedAgentsStreamSessionEventsUnion) bool {
    if !interactive { // your own flag
        return false
    }
    fmt.Printf("Allow tool call %s? (y/n) ", e.ID)
    var answer string
    fmt.Scanln(&answer)
    return answer == "y"
}
```

Call `approve(current)` inside your loop over the beta `StreamEvents` stream whenever `current.EvaluatedPermission` is `anthropic.BetaManagedAgentsAgentEvaluatedPermissionAsk`, then send allow or deny as a tool confirmation event.